**The `ant-did` file in a Claude Desktop on 3P data copy**

`ant-did` is a file in the application-data directory of Claude Desktop on third-party (3P). After an administrator copies a user's data to a new device, this file must have the same contents there as it has on the old device. An administrator compares the two when chats, tasks, Code sessions, or projects are missing. If the contents differ, the administrator starts the copy again from step 1.